**Sending a fixed identity to your collector**

Claude Desktop on third-party (3P) normally fills `enduser.id` with the signed-in identity and `process.owner` with the operating-system login name in its OpenTelemetry export. To send a constant of your choosing instead, supply a static value such as `{"process.owner": "lab-machine"}`, which is exported in place of the login name. A static `enduser.id` wins over the signed-in identity in the same way, and turning `endUserAttribution` to `false` does not suppress it. Both overrides are written in the `otlpResourceAttributes` key.